At a small payments startup, the only infrastructure engineer wonders how much isolation an AI bug-hunting setup needs. One agent only reads code; another part of the work runs the application and attacks it.

In "Using LLMs to secure source code" (May 27, 2026), Anthropic advises matching the isolation to the threat model, the team's definition of what counts as a vulnerability. Containers are fine for the discovery agent, which reads code looking for flaws. The target application and its proofs of concept (PoCs, working demonstrations that a bug can be exploited) need more: a microVM like Firecracker, or a full VM, with egress (outbound traffic) locked down so nothing can reach production systems. Anthropic adds a firm rule: never have credentials such as `~/.aws`, `~/.ssh` or `.env` available to the agent. The engineer checks that none of those files appear in either environment.